An IT administrator at a courier company has been asked to look over a way of connecting the company's fleet data to Claude. Before he replies, he wants to know how many tools it exposes and what they are called.

The plugin is MyGeotab MCP, which brings live fleet data from MyGeotab into Claude, and its page in the Claude marketplace lists 24 tools by name. Among them are `Add`, `Get`, `GetCountOf`, `GetEntity`, `ListEntities`, `AskDataAgent` and `GetSkill`. The list is alphabetical, running from `Add` to `ListEntities`, and most of the names begin with "Get". The remaining tools carry names that refer to reports, dashboards, vehicles, devices, faults, compliance and media. The administrator can read the full set under the "Tools" heading of the MyGeotab MCP listing on claude.com.